Going through logs on a support shift, Ingrid sees that her company's scheduling app failed to renew a customer's Zoom access, and the failure carries the number 4735. She needs to know what it means and what the app should do.

According to the guide "Building a SaaS App with Zoom OAuth Integration", in the partner-built Zoom plugin for Claude in Anthropic's knowledge-work-plugins repository, error code 4735 during a token refresh means the refresh token has expired. The app should prompt the user to authorize again:

```javascript
try {
  await refreshToken(user.zoom_refresh_token);
} catch (error) {
  if (error.code === 4735) {
    // Refresh token expired - prompt re-authorization
    res.redirect('/connect-zoom');
  }
}
```

In the guide's example, `/connect-zoom` is the route that sends a user to Zoom's authorization page, so the redirect restarts the authorization flow. Further help is in `oauth/troubleshooting/token-issues.md`.